**`crossSessionInbound`**

`crossSessionInbound` is the Claude Code setting that chooses what a session does with inbound messages. It covers messages your other sessions send with the `SendMessage` tool or through the desktop app, plus messages posted to the session's inbox socket.

| Value | Effect |
| :- | :- |
| `accept` | Each message is delivered to Claude. |
| `hold` | A notice appears for each message, which isn't delivered. Held messages are released if an `accept` later applies. |
| `refuse` | Each message is dropped without delivery. |